**Quick one on Claude for commerce: when the merchant agent proposes an edit, does the model make up the ID I track it by, and what does my operator see?**

The server generates the ID, not the model. Every write that the merchant agent proposes becomes a staged change, a pending proposal carrying that server-generated ID. This holds for all five kinds of write: campaigns, promotions, inventory actions, price changes, and listing updates.

The operator sees the staged change as a preview card and reviews it before anything is applied. For example, a proposed fix to a product listing shows up as a card while the live listing stays as it was. It changes only after a person approves outside the conversation.